**Recipe: a three-page reading pack for tuning a Claude Fable 5.2 agent**

A developer wants local copies of the Claude Platform pages that bear on an agent built with Claude Fable 5.2, but the session lacks the tools of the Claude Platform docs MCP server. When those tools are missing, or when a call to one of them fails, `curl` or a web fetch tool can still read the docs. Run the fetch before concluding that it is blocked. Addresses ending in `.md` come back as Markdown.

```bash
base=https://platform.claude.com/docs/en
curl "$base/build-with-claude/prompt-engineering/prompting-claude-fable-5-2.md" > prompting.md
curl "$base/about-claude/models/optimizing-for-cost-and-intelligence.md" > cost.md
curl "$base/test-and-evaluate/strengthen-guardrails/reduce-latency.md" > latency.md
```

**The first download** is the prompting guide for Claude Fable 5.2 and Claude Mythos 5.2. It offers prompt text together with advice, and it says in which order to apply the advice, so find that order before editing anything. Search it for whichever concern matches the agent: effort, early stopping, approvals, code ownership, progress updates or subagents. It also treats built-up caution, instructions and harnesses that were written for earlier models, and reports and refusals.

**The second download** is the Cost Optimization page. For prompt work, the part to find is its guidance on telling a Claude model that time matters and showing the model the elapsed time.

**The third download** is Reduce Latency, whose path runs through `test-and-evaluate/strengthen-guardrails`. It describes how latency is measured and lists the ways to lower it, which gives the developer a method for checking speed before and after the prompt edits.

Saved files are snapshots, so rerun the three commands when starting a new round of tuning.